A git filter or helper might have needed its full path after an update to Claude Code 2.1.326 (November 16, 2026). The operations concerned were creating a worktree, running `/teleport`, and IDE checkouts. The cause was a change in how Claude Code ran git for them: from that version, git ran with a stricter `PATH`.